`GET https://api.zoom.us/v2/meetings/{meetingId}` retrieves the details of one Zoom meeting, according to the rest-api skill of the Zoom plugin for Claude. The path ends in the meeting's ID, and the request carries a bearer token in the `Authorization` header. The reply is JSON, with fields that include `topic`, `start_time` and `join_url`.

```bash
curl "https://api.zoom.us/v2/meetings/93123456789" \
  -H "Authorization: Bearer ACCESS_TOKEN"
```